After an acquisition, a software company wants one script that links the acquired firm's Slack to Claude, caps spending, and clears out old configuration. The engineer planning it needs to know which steps code can't perform.

The Claude Tag API (beta, Claude Enterprise organizations only) manages Claude Tag in Slack, but some tasks stay in claude.ai. They include:

* Connecting or disconnecting a Slack workspace or Enterprise Grid
* Changing the organization's Slack defaults, on the **Slack** page in Claude Tag settings
* Deleting a Claude Tag Bundle
* Managing Claude Tag spend limits
* Changing a Claude Tag setting that isn't one of the API's six settings

His runbook therefore needs manual steps. A person connects the new Slack workspace, sets spend limits, and deletes unwanted Bundles in claude.ai, and the script handles only the work that the API covers.